**Sanity check: ten turns, my code rewrites history once, at turn 3. How many preserved-thinking breaks should I log?**

One. Preserved thinking is the Claude API check, on models such as Claude Fable 5.2, that ties each `thinking` block to the system prompt, tools and messages that came before it. With the `drop_block` behavior, blocks that no longer match are dropped and listed in the response's `input_transformations`. In your example you will see entries on eight of the ten responses, because thinking invalidated by the turn 3 edit is sent again with each later request and fails again each time. Those eight responses all trace back to a single edit, so record one break for the conversation.